# Decision guide: wait, change habits or ask for more in Claude for Government

A Claude for Government seat tier, the allowance package assigned by an administrator, comes with a 5-hour window for short bursts and a 7-day window for the whole week, both running at once. The right response to running out depends on the pattern.

**You hit a limit once.** Wait. Each window refills by itself on its own schedule, and no request is needed.

**Your allowance drains in long conversations.** Change how you work. Every message makes Claude reread the conversation, so length adds to the cost. Begin a new conversation for unrelated work, or whenever the earlier messages are no longer needed. Carry long work through in a single sitting, since returning to a long conversation after a break can make the first message use much more.

**You keep hitting limits.** Talk to your organization owner, who can move you to a seat tier with a larger allowance. The move does not erase what you have used: the usage accumulated in each window carries over and is measured against the new allowance size. If your seat tier is self-managed, the owner has a second option and can reset your usage limits.

**The block comes from the organization.** On a self-managed seat tier, the organization also draws from a shared credit balance. Messages stop when that balance is spent, or when the organization reaches the spend cap set by the tenant administrator. Tell the organization owner in both cases. Anthropic resolves a spent balance by adding credits to the account. A reached cap lifts when it resets or when a tenant administrator raises it.